**Typing `secret:<id>` into the value field doesn't create a reference**

Entering something like `secret:example-api-token` in the value field of the claude.ai custom connector form stores that literal text as the credential's secret. It doesn't link the credential to a value held by the self-hosted Agent Proxy. A person who isn't offered secret references on the form should confirm that an Agent Proxy key exists, then have the credential saved by someone who can manage the whole organization. Saving a real reference requires the checkbox named **Use secret references from your self-hosted agent proxy**.